# How to Handle a 409 `conflict_error` When Creating a Dream

A dream, in the Claude API's beta Dreams feature, is an asynchronous job that writes a reorganized version of a memory store. These steps deal with a create request that is rejected because its target store is held by another dream.

1. **Confirm the error.** A `BetaTargetStoreHeldErrorObject` arrives with status 409 and `type: "conflict_error"`, and the response sets the `x-should-retry` header to `false`.

2. **Check the request's `output_behavior`.** This setting picks the memory store that a dream writes its result to, and it is either `create_new` (the default when it is left out) or `update_existing`. The error is returned for requests that set `update_existing` while another dream writing into the same store hasn't fully stopped. That dream is `pending` or `running`, or it has just stopped and is still finishing its last writes.

3. **Identify the other dream.** Read the error's optional `message`, which gives that dream's ID when the server can identify it.

4. **Act on its status.** If it has already reached `completed`, `failed`, or `canceled`, a short wait followed by a retry is enough. Otherwise, either let it end or cancel it, and then retry.

Canceling uses the endpoint that stops a `pending` or `running` dream:

```
POST /v1/dreams/{dream_id}/cancel
```